Each time the staff of a wedding-planning service tweak their Claude assistant's instructions, a developer copies the old text into a file named `prompt_v7_final`. She wants one definition of the assistant and real version tracking.

The `anthropic_beta_agent` resource in the Anthropic Terraform provider (in beta) provides both. An agent bundles a model, a system prompt and tools, and it needs an organization with access to Claude Managed Agents.

```hcl
resource "anthropic_beta_agent" "planner" {
  name        = "wedding-planner"
  description = "Drafts timelines for couples."

  model = {
    id = "claude-opus-5-6"
  }

  system = "You are a calm, organized wedding planner."

  tools = [
    {
      agent_toolset_20260401 = {
        configs = [
          { web_search = { enabled = false } },
          { web_fetch = { enabled = false } },
        ]
      }
    },
  ]
}
```

Every change to this block, once applied, publishes a new server-side version of the agent. The resource exports `version` so that a particular version can be pinned.